A small design studio on the Team plan wants to be sure it isn't stuck on an old Slack integration. Marco, the studio's admin, has read about switching channels to a newer version and has been hunting through the admin settings for a **Claude Tag version** option. He can't find one anywhere. All he sees is a single switch labeled **Respond in channels**.

Nothing is broken, and nothing is hidden from him. A Team plan organization that has the single **Respond in channels** switch does not have **Claude Tag version** controls at all. For such an organization there is nothing to migrate from the earlier Claude in Slack to Claude Tag, so Marco can stop searching. Steps such as finding Legacy channels and setting them to **New** belong to organizations that do have version controls.